A brewery's batch-scheduling agent on Claude Opus 4.8 gets guidance from a Haiku model through a helper tool, and it copies that guidance into a daily log for the head brewer. The team now wants Claude Opus 5.6 as the main model.

That helper is the advisor tool (beta), and two things change. First, a Messages API request to Claude Opus 5.6 must use a supported advisor. The API rejects Sonnet models, Haiku models and Opus models before Claude Opus 5 in that role, so the Haiku advisor has to be replaced.

Second, every supported advisor returns its advice encrypted. Code migrating from Claude Opus 4.8, 4.7 or 4.6, or from Claude Sonnet 5, needs updating wherever it reads the advice text. For the brewery, that is the routine that writes the log.